The founder of a marketing agency set up the company's Claude Team plan and became its Primary Owner. Now her inbox fills with messages from designers asking about seats, because her name and email are what members find on their account page.

That is the default in Claude: when no contact is set, members see the Primary Owner's name and email in Settings > Account. To redirect them, she or another Owner can set an internal help contact, meaning the person or team inside the organization who handles questions about access, seats, and features the organization manages. The setting exists on Team and Enterprise plans. Once she saves her operations lead's email address as the contact, members see that contact in Settings > Account in place of her own name and email. The contact isn't shown in the Claude mobile apps.